**The proxy in my Claude Platform MCP tunnel setup logs `no route for host`. I already corrected `config.yaml`, and I figured it would pick up the edit by itself.**

It needs a restart. In MCP tunnels (research preview on Claude Platform), `no route for host` has two causes: `tunnel_domain` differs from the domain assigned to the tunnel, or `config.yaml` was edited and the proxy wasn't restarted afterward. Your description fits the second, but check the first too. Open the tunnel detail page, copy the domain shown there exactly into `tunnel_domain`, and then restart the proxy:

```bash
docker compose restart mcp-proxy
```